During code review, Fatima notices that a junior colleague's Windows meeting app prints every AI reply straight to the screen, with no check that the request succeeded. She looks for the test that belongs before the display step.

The partner-built Zoom plugin's AI Companion example for the Zoom Meeting SDK for Windows has one. Answers from AI Query, the feature for asking about meeting content, come as an `IMeetingAICompanionQueryItem`, and the item carries an error code. The example displays the answer only when `GetErrorCode()` returns `MeetingAICompanionQueryRequestError_OK`. Any other code sends it down the error path, where it reads `GetErrorMsg()`.

```cpp
MeetingAICompanionQueryRequestError errorCode = pQueryItem->GetErrorCode();
if (errorCode == MeetingAICompanionQueryRequestError_OK) {
    // Display answer to user
} else {
    // Handle error
    const zchar_t* errorMsg = pQueryItem->GetErrorMsg();
}
```

This check sits inside `onReceiveQueryAnswer`, after `pQueryItem` has been tested for null.